Access to cloud analysis data and workflows can be added to Anthropic's bio-research plugin with one extra download. The file to fetch is `txg-node.mcpb`, published at https://github.com/10XGenomics/txg-mcp/releases. That binary installs the genomics platform MCP server, which the plugin's `start` skill lists as an optional, separate installation.